# How to probe a Zoom RTMS pipeline before deep debugging

These steps follow the RTMS 5-Minute Preflight Runbook, the file `skills/rtms/RUNBOOK.md` in the partner-built Zoom plugin of the anthropics/knowledge-work-plugins repository on GitHub. The runbook exists to surface the most frequent Zoom RTMS problems fast, ahead of any deeper investigation. RTMS, in its description, is backend-first media ingestion, and the probes below target the backend service.

**1. Call the two endpoints.** With `RTMS_BASE_URL` set to the base URL of your service, run:

```bash
curl -sS "$RTMS_BASE_URL/api/health"
curl -sS "$RTMS_BASE_URL/api/pipeline/status"
```

`GET /api/health` should report that the service is alive. `GET /api/pipeline/status` should show the number of active sessions that you expect. A passing result is healthy service JSON together with correct visibility of the active pipeline.

**2. Run mock or media probes around the start event.** The runbook expects three behaviors:

- Media sent before the lifecycle start event is rejected.
- The start event makes the pipeline active.
- Media sent after the start is accepted.

**3. Review media subscription and gating.** Make sure that the media types you request match your processing path. Confirm that media packets belonging to inactive sessions are rejected or ignored. Expose a pipeline status endpoint for observability if the service lacks one. According to the runbook, these measures keep a service from silently handling packets while the lifecycle is not active.